**`AnthropicGoogleCloud()` as the replacement constructor**

`AnthropicGoogleCloud()` builds the beta Python SDK client for Claude Models on Google Cloud (Anthropic managed). Typical Claude SDK samples construct the Claude API client and read an API key, so they need their import and constructor exchanged before they run on this offering. The Python replacements are:

```python
from anthropic import AnthropicGoogleCloud

client = AnthropicGoogleCloud()
```

Samples in other SDK languages get the same treatment with that language's Google Cloud client.